**Looking up one execution of a deployed agent**

Priya maintains a reporting agent for a logistics company, deployed through Claude Managed Agents. A colleague has pasted the identifier of last night's execution into a ticket and asked what happened. Priya wants the record of that one execution and nothing else.

The Claude API has a beta endpoint for this, called Get Deployment Run. A deployment run is the record of a single execution of a deployment, and the endpoint retrieves one run at a time:

```
GET /v1/deployment_runs/{deployment_run_id}
```

Priya puts the identifier from the ticket in place of `{deployment_run_id}` and sends a GET request with the beta header `anthropic-beta: managed-agents-2026-04-01`. The response is a `BetaManagedAgentsDeploymentRun` object. It tells her whether that execution succeeded or failed at creating a session, but it does not follow the session's lifecycle afterward.